**Said yes to the offer, got a crash, then silence**

Ravi, a bootcamp student, accepted a dialog at Claude Code's startup to switch to a smoother display. Claude Code relaunched and crashed. The next time he opened it there was no warning, and the dialog was gone too.

The dialog was for fullscreen rendering, a research preview mode of the Claude Code CLI. After a failed fullscreen start Claude Code usually prints one of two lines, `Claude Code's fullscreen renderer didn't finish starting last time on this machine` or `Claude Code's fullscreen renderer has repeatedly failed to start on this machine`. Ravi's case is an exception. When a user accepts the startup dialog and the relaunched session crashes, Claude Code prints neither line and doesn't show the dialog again on that Claude Code version.

Ravi doesn't need the dialog to try again, because `/tui fullscreen` does that from any conversation.